**`"no_verdict"` and `"unavailable"`**

These two `classifier_verdict` values, on Claude Code's OpenTelemetry event `claude_code.tool_decision` (v2.1.301 or later), mark tool calls that Claude Code denied without a verdict from the auto mode classifier. `"no_verdict"` means the check ran but gave no usable verdict, and the denial doesn't mean the classifier found the call unsafe. `"unavailable"` means the request to the classifier failed, for example on a rate limit, timeout or connection error. With server-side classifier review, `"unavailable"` also marks a call denied because the server returned no safety verdict.